**Q: Someone on my team cited "3.1%" in a discussion of prompt cache durations. 3.1% of what, and where does it come from?**

It is the share of paused turns at which the 5-minute and 1-hour prompt cache cost the same. Anthropic measured it on Claude Fable 5.1 on August 23 and 26, 2026, with a 20-issue triage job and `max_tokens` at 4,096, computing costs from each response's `usage` fields at list prices.

The per-session means from August 26 fall on either side of it. With no pauses, the 5-minute cache was cheaper ($2.42 USD against $3.09 USD). With 10% of turns paused, the 1-hour cache was ($2.96 USD against $4.50 USD). The figure applies to that model and job.